# Questions and Answers on Missing Values in the Zoom Captions Listener

These answers describe `ClosedCaptionControllerEventListener`, the C++ event listener in the Zoom plugin's Windows Meeting SDK captions example (`partner-built/zoom-plugin` in the `anthropics/knowledge-work-plugins` repository).

**Must both callbacks be supplied?**
No. The constructor parameters `onTranscription` and `onCaption` are optional and default to `nullptr`. They are saved in `m_onTranscription` and `m_onCaption`, and each member is tested before it is called.

**Why do SDK types appear without a prefix?**
The implementation file states `using namespace ZOOMSDK;`, so a type such as `ILiveTranscriptionMessageInfo` is written without `ZOOMSDK::`.

**What happens when a transcription message pointer is null?**
Both transcription message handlers open with an early return:

```cpp
if (!messageInfo) return;
```

**Which other pointers are checked?**
The listener tests each SDK pointer that it uses. These are the manual caption text `ccMsg`, the content of a transcription message, and the language objects `spokenLanguage` and `transcriptLanguage`. The two languages in `onLiveTranscriptionMsgError` are tested separately, so one can be logged when the other is null.

**How is an anonymous request for a transcript logged?**
`onRequestForLiveTranscriptReceived(unsigned int requester_id, bool bAnonymous)` lets the flag decide what is printed. A true `bAnonymous` produces "(anonymous)", and a false one produces the requester's ID:

```cpp
std::cout << "Live transcript requested by user " 
          << (bAnonymous ? "(anonymous)" : std::to_string(requester_id))
          << std::endl;
```